An oncology fellow helping draft a chemotherapy protocol needs a starting point for handling low neutrophil counts. The template hematologic toxicity table in the clinical-trial-protocol skill (Anthropic's anthropics/healthcare repository) offers one, based on ANC, the absolute neutrophil count. Grade 3 neutropenia (0.5-<1.0 × 10^9/L) is held until ANC ≥1.5 × 10^9/L, then restarted at the same level if recovery takes ≤7 days or one level lower if longer. Grade 4 (<0.5 × 10^9/L) is held to the same threshold and reduced one level. Febrile neutropenia means hold, hospitalize and give broad-spectrum antibiotics until the participant is afebrile for 48 hours and ANC is ≥1.5 × 10^9/L. Treatment restarts one level lower with G-CSF prophylaxis considered, and a second occurrence despite G-CSF means discontinuation. These are template values for a preliminary protocol, not medical advice.